A platform engineer adds code to the Anthropic SDK for Go that rewrites outgoing requests. It works on the first attempt, but she is unsure what happens when a request has to be sent a second time.

The repository's own rules in `REVIEW.md` of anthropics/anthropic-sdk-go cover this. Middleware that replaces `req.Body` without also setting `GetBody` and `ContentLength` is reported as Important. Without `GetBody`, later middleware and `net/http` can't resend the body on a retry or redirect. A stale `ContentLength` makes `net/http` fail the request. So whenever she replaces `req.Body`, she sets `GetBody` and `ContentLength` as well.

The response side has a matching rule. Middleware that reads a whole `res.Body` up front is flagged unless it closes the body and puts back a readable copy.